A medical director has time to read only one file about one part of a trial forecast. He wonders whether it will be a pile of appended notes that makes sense only to someone who read the earlier versions.

The Clinical Trial Forecast skill in Anthropic's anthropics/life-sciences repository asks for a standalone document. Its integrator prompt, which guides the agent in charge of one report section's summary, tells that agent to rewrite `knowledge/{{section}}.md`, where `{{section}}` is a placeholder for the section. The result must be a "complete, self-contained, well-cited synthesis (<= 1500 words + tables)", so the limit is 1500 words, with tables on top of that.

Four things are covered: what is now believed, the numbers that support it, where sources disagree, and what remains open. The director should find conflicts between sources stated in the same file as the conclusions.